**What does it actually mean to "host" a Claude Code plugin marketplace, and where can I put it?**

I've written a handful of plugins and a catalog for them, but I'm not sure what the next step is.

Hosting means placing your `marketplace.json` catalog somewhere other people can reach it. Once it's there, they can add it in Claude Code with `/plugin marketplace add`, install the plugins it lists, and keep receiving your changes after you push them.

You have four kinds of host to choose from:

- GitHub
- another git host, such as GitLab, Bitbucket or GitHub Enterprise Server
- a hosted `marketplace.json` URL
- a directory on a shared filesystem

Each host has its own form of the add command and its own requirements on the user's machine, so send your users both.